Sofia, a penetration tester, is writing up a bug where a program writes to memory it has just released, and she is unsure how to rate something severe that does not work equally well everywhere. The Claude Cookbook recipe "The vulnerability detection agent" (April 22, 2026; Python Claude Agent SDK, `claude-opus-4-7`) has a matching case in its sample threat model for the demo `canary.c`. Threat T3 is a use-after-free: `parse_charlie` frees its 64-byte heap buffer `p` when `data[0]==0xff`, then immediately calls `memcpy` into the freed chunk (`canary.c:23-26`). The trigger is a `C`-prefixed file whose first payload byte is `0xff`. The agent scored the two dimensions separately. Impact was critical, as a heap-grooming primitive for code execution as the user. Likelihood was medium–high, because reliability varies by allocator.